To check a school district's staff tech helper, a developer wrote a test that compares Claude's reply with the stored help article character by character. The test fails on replies that look correct and read well.

Grounding Claude in a knowledge base, a fixed set of reference entries in the prompt, need not produce verbatim copies. In Anthropic's IT support example, Claude rewrote each entry's terse steps as a friendlier, fuller numbered list and kept the specifics: password.ourcompany.com, GlobalProtect and "vpn.ourcompany.com". This three-step entry came back as four steps:

```text
1. Install GlobalProtect from software center
2. Open GlobalProtect, enter "vpn.ourcompany.com"
3. Use AD credentials to log in
```

Claude split step 2 in two, with opening the application first and entering the server address after it. A better test for the district's helper looks for each article's addresses and application names, and ignores exact wording and step counts.